Whether a regulatory development calls for action, disclosure, a policy change or escalation is a decision for a licensed attorney, even when an agent has already labeled the item. Labels produced by a configurable threshold can miss in both directions: "informational" items can matter to the business, and "material" ones can prove inapplicable. For this reason Anthropic's README for Reg Monitor, the `reg-monitor` Managed Agent template in claude-for-legal, describes its digest entries as screened leads instead of legal conclusions and tells teams to review each digest.